`claude plugin eval .`, typed from a plugin's root directory, is the most common way to run Claude Code plugin evals. The `.` target names the plugin root, so Claude Code loads that plugin and runs every case under its eval directory.

```bash
claude plugin eval .
```

Leaving the target out has a matching effect, because the command then treats the current directory as a path. Plugin evals require Claude Code v2.1.269 or later.